**Comparison: three analysis skills in the Claude for Financial Advisors plugin**

Skills in Anthropic's Claude for Financial Advisors plugin use information from a firm's connected systems to help with a specific task. Three of them examine a client's finances, each from a different angle.

| Skill | What it examines | What the advisor receives |
|---|---|---|
| Alternative investments brief | A household's alternative investments, pulled from iCapital or Addepar | A meeting-ready summary shown alongside the rest of the portfolio |
| Estate and tax brief | The estate plan against actual account titling and beneficiaries, plus the prior year's taxes | Mismatches surfaced for review, and CRM follow-up tasks that the skill can create |
| Portfolio rebalance review | Holdings against the client's target allocation | Flags for drift and concentrated positions, and a first-draft explanation |

Two of the skills work by checking a client's actual position against an intended one. Portfolio rebalance review measures the portfolio against its target allocation, while Estate and tax brief tests whether account titling and beneficiaries agree with the estate plan. Alternative investments brief is a consolidation task: it replaces the job of reconciling separate statements by hand. The rebalance skill also saves writing, since its explanation is one that an advisor would otherwise compose from scratch.

Estate and tax brief should not be confused with the Wealth.com connector, which covers the same subject area. A connector provides access to a provider's information. Wealth.com gives Claude a structured view of each client's estate and tax picture, including trust and will summaries, tax return insights and the full balance sheet. With it, advisors can begin planning from an organized summary instead of documents spread across multiple systems.